**Research in Claude.ai for sales benchmarking**

Research is a Claude.ai feature that, once enabled, lets Claude compare a user's internal sales data with current market intelligence. The user turns it on and requests market context. An example prompt: "Pull my metrics, then research industry benchmarks for SaaS companies our size. How do we compare on win rate and sales cycle?" Claude can then set the company's own figures beside the external benchmarks.